**Is it safe to paste a token into a script run with `sudo`?**

*I'm about to run the token-saving script on my self-hosted Agent Proxy's Linux VM. The prompt hides my typing, so nothing records it, correct?*

That depends on your `sudo` configuration. Run `sudo -l` first. If the output lists `log_input`, `log_ttyin`, or `LOG_INPUT`, `sudo` can record the token. In that case, sign in as root without `sudo` and run the script without it.

Otherwise, run the root-owned script that prompts for the token and stores it on the proxy's VM:

```bash
sudo /usr/local/sbin/save-agent-proxy-secret
```

Either way, work in your own terminal and enter the token only when the script waits for it. Paste it, then check that the script prints `Saved`.